A housekeeping script for a camping-gear comparison site walks a session's threads, stops the slow ones, archives the quiet ones, and warns when there are too many. It began receiving 400 responses once the agent took on large background jobs.

Those jobs are workflow runs (Claude Managed Agents dynamic workflows, beta, header `managed-agents-2026-04-01`), executions of agent-written programs that run many agents. A run's threads, identified by their `workflow_run_id`, follow different rules:

- They are exempt from the session's child-thread limit.
- They can't be stopped by thread ID.
- They can't be archived while their run is open. The request returns 400 with `error.details.error_code: "workflow_run_open"`, unless the server has already archived the thread.

The script should leave these threads alone, since the server archives them. To halt the work, ask the agent to stop its runs.